Neither deleting a project nor canceling a subscription detaches a workspace from your own bucket. For that reason, both actions belong after the bucket has been retired: workspaces taken off it, no new objects arriving, and Anthropic's grants removed once the Anthropic account team has confirmed that Anthropic no longer uses it. This ordering holds for customer-owned storage in the Enterprise Frontier Safeguards (EFS) beta on Claude Models on Google Cloud (Anthropic managed).